While designing a database for a wedding-planning marketplace's security records, a developer put machine checks and human sign-offs on Claude settings in a single column. She assumed that people only weigh in where no check is possible.

Security posture in claude.ai, which rates Claude settings against Anthropic's recommended controls, keeps the two apart. An attestation is a person's recorded statement of how the organization stands on a control, and it is not the result of a check. Most controls can carry one. That includes automatic controls such as `sso_enabled`, whose current value is checked against a recommended value, and it holds whatever the check returned.

Her schema should therefore store attestations as their own records and allow them on automatic controls as well as manual ones. It should not assume that every control accepts one.